Seeing a `user.message` or `user.interrupt` that you sent show up two times on a Claude Managed Agents session stream is expected. One appearance represents the event queued behind earlier events, and the other represents the agent having processed it. The two are told apart by `processed_at`, which is `null` on the queued copy and populated with a timestamp on the processed copy.